Until a company's internal Anthropic organization has been linked to its customer-serving organization, merely selecting the internal one in the Verification Portal can block the link between them. Opening the portal from the internal organization carries the same risk. This caution applies to companies that offer their customers Enterprise Frontier Safeguards (EFS), which have a set order of steps to follow for the internal organization.